Why would a newly added model on a self-hosted Claude Managed Agents server run at the default effort level of a model that came before it? A likely place to look is the model entry that was added for it. When the entry doesn't state a default, the model can inherit one from an earlier model. The setting that states the default, and that each added entry should carry, is `effort_default`.